# Worked example: adapting another host's entry point for Claude

A team runs a remote custom connector whose MCP App, Example Studio, already renders in Claude. They want it listed on Claude's Artifacts page, which takes a tool marked as a global entry point. Their organization has access to entry points, and their users have the unified experience that combines chat and Cowork.

The tool they pick was written for a different host and already has this `_meta`:

```json
"_meta": {
  "openai/ui": { "entrypoints": [{ "type": "global" }] }
}
```

**Step 1: keep the key.** Claude reads `openai/ui`, a key that originates in the OpenAI MCP extensions. Its `entrypoints` list already contains a `global` entry, so that part stays.

**Step 2: add what Claude needs.** The mark isn't enough without `ui.resourceUri` in the same `_meta`, so the team adds it.

**Step 3: set a `title`.** Claude shows it together with the connector's name. "Example Studio" fits the 60-character maximum and mentions neither Claude nor Anthropic.

**Step 4: check the `description`.** Claude can also call this tool in a conversation where the connector is turned on, so the text has to work there as well.

The server's `tools/list` result now returns:

```json
{
  "name": "open_studio",
  "title": "Example Studio",
  "description": "Open Example Studio.",
  "inputSchema": { "type": "object" },
  "_meta": {
    "ui": { "resourceUri": "ui://example/home" },
    "openai/ui": { "entrypoints": [{ "type": "global" }] }
  }
}
```

A team that builds on the MCP Apps SDK reaches this result by handing the `_meta` object, with both keys, to `registerAppTool()`.